**Checklist: a quieter chat panel in the Claude Code VS Code extension**

Work through these items to trim the extras that the Claude Code VS Code extension shows. Versions are minimum extension versions.

- [ ] **Suggested prompts.** The gray italic text that can fill the empty prompt box after a reply is a proposed next prompt, which you accept with `Tab` and then send. Every suggestion involves a brief background request, counted toward plan usage limits or API costs. Uncheck `claudeCode.promptSuggestions` (v2.1.326, on by default) to stop them. The change applies to new sessions and to reopened ones.
- [ ] **Fix actions.** Errors and warnings in the editor, along with failed tests, offer **Fix with Claude Code**, which writes a fix request into the prompt box when selected. Set `claudeCode.showFixActions` (v2.1.331, default `true`) to `false` to remove the entry.
- [ ] **Onboarding checklist.** The graduation cap icon marks it. Set `claudeCode.hideOnboarding` to `true`; the default is `false`.
- [ ] **Scroll jumps.** Sending a message normally moves the conversation to its bottom. Turn off `claudeCode.scrollToBottomOnSend` (v2.1.275) and the view remains where you left it.
- [ ] **Pinned message.** `claudeCode.pinPrompt` (v2.1.330) is what holds your message at the top as you scroll through a reply. It defaults to `true`; uncheck it if you don't want the pin.
- [ ] **Spinner wording.** While a turn runs, the conversation spinner cycles through verbs. `claudeCode.spinnerVerbs` sets them, taking the `mode` and `verbs` fields that the Claude Code CLI's `spinnerVerbs` uses. Its default value is:

```json
{"mode": "append", "verbs": []}
```